An AWS KMS key used for customer-managed encryption keys (CMEK) on Claude Platform on AWS has two placement rules. It must be created in the AWS account that hosts your organization, and it must be in the same region as the workspace you plan to attach it to. In the AWS KMS console, switch to that region before clicking **Create key**. With the AWS CLI, pass that region through the `--region` option of `aws kms create-key`.